The `id` field of a `ServiceAccount` object in the Claude API is a string holding the tagged ID of the service account, a named non-human workload identity. The tag is the prefix `svac_`. Create Service Account (`POST /v1/organizations/service_accounts`) returns it in the response next to the admin-chosen `name` slug, as in this excerpt:

```json
{
  "id": "svac_01SDCCSbTxrXDpWc1phhtcfK",
  "name": "ci-deploy-bot"
}
```